**Organization default model (Claude Enterprise, Claude Code)**

The organization default model is an admin setting that decides which model new Claude Code sessions start on. It is available on Claude Enterprise plans when members sign in through claude.ai or the Anthropic API. The default is a starting point, and members remain free to switch models. An override can be turned on to return them to the default, while limiting which models they can pick is the job of organization model restrictions. The setting doesn't reach sessions on Amazon Bedrock, Google Cloud's Agent Platform, Microsoft Foundry, or Claude Platform on AWS.